**Our Slack admin just handed me a code from Claude. What do I do with it?**

That code pairs your Slack workspace with Claude Tag, and redeeming it takes an Owner of the Claude organization that will hold the pairing. On the setup page in claude.ai (Organization settings › Products › Claude Tag), put it in the `Paste the pairing code` field. Once it's accepted, `Connected to` and your workspace name appear. Then click `Pair workspace`. Move quickly, because the code works once and expires 15 minutes after it was generated. Pairing links your Claude organization to Slack, and Claude Tag joins the workspace the way a new member would, with its own profile.